**Pruning history without repeatedly breaking the cache**

To trim an agent's history on the Claude API while keeping prompt caching useful, leave the message array byte-for-byte unchanged most of the time and prune rarely. A claims agent, for instance, can let large tool results accumulate and remove them all at once when it moves to the next claim. The price is a single cold miss per prune, followed by renewed cache reads. This client-side pattern is called jagged compaction. If the model runs a preserved thinking check, drop the affected thinking blocks during the prune or use server-side edits instead.